Letting an owner accept a quote or change just one figure requires that the calculation be visible. Suppose an earlier job covered 4 rooftop units for USD 14,200, or USD 3,550 each. A new job of 5 units comes to USD 17,750, and a USD 900 allowance for one unit on a lower roof with harder access brings the total to USD 18,650. Writing out this kind of working is what the proposal-builder skill in Anthropic's small-business plugin directs Claude to do when it prices from a comparable job.